A static-site generator includes a helper, written in the Claude Haiku 3.5 days, that edits Markdown files and runs little snippets to check links. Its new maintainer has worked through the general Claude Haiku 5.5 checklist and wonders whether the two tool declarations can stay.

They need updating. Messages API code starting from Claude Haiku 3.5 or earlier has additional changes beyond those for every starting model:

- Code execution: replace `code_execution_20250522` with `code_execution_20250825` or a later version.
- Text editor: move the tool to `text_editor_20250728`.

Each item applies only if the code uses that tool; this helper uses both. The old model ID also gives way to the Claude Haiku 5.5 ID for the platform, `claude-haiku-5-5` on the Claude API. Code starting from Claude Haiku 4.5 stops after the general list.